**A missing `thinking` block on Claude 4.5 and earlier models**

If a Claude 4.5 or earlier model returns no `thinking` block even though the Messages API request set `thinking.type` to `enabled`, look at the last entry in `messages`. When that entry is an `assistant` message for Claude to continue, the API handles the call as though extended thinking were off, without raising an error about it. Such a trailing message is a prefill. This differs from pairing a prefill with structured outputs (`output_config.format`), which does produce a 400 error on these models.